# Code Review Notes: Three Message Loop Mistakes in Windows Zoom Video SDK Apps

These notes follow windows-message-loop.md, a troubleshooting guide in the video-sdk skill of the Zoom plugin. That Claude plugin, which helps plan, build and debug Zoom integrations, lives in partner-built/zoom-plugin in the anthropics/knowledge-work-plugins repository on GitHub. The guide explains why Zoom Video SDK callbacks don't fire, and it lists three common mistakes involving the message loop, the code that retrieves and dispatches Windows messages.

**No loop at all.**

```cpp
sdk->joinSession(context);
while (!g_joined) {
    Sleep(100);  // No message processing!
}
```

Nothing in this wait processes messages, so the callbacks never fire and the wait never ends.

**A loop on the wrong thread.**

```cpp
void WorkerThread() {
    sdk->joinSession(context);
}

int main() {
    std::thread worker(WorkerThread);
    MSG msg;
    while (GetMessage(&msg, NULL, 0, 0)) {
        TranslateMessage(&msg);
        DispatchMessage(&msg);
    }
}
```

Here a loop exists, but it runs on the main thread while the worker thread joined the session. SDK callbacks are tied to whichever thread called `joinSession()`, so the main thread's loop does not help them. The guide's fix is to run the message loop on the same thread that calls the SDK methods.

**A blocked loop.**

```cpp
void onSessionJoin() override {
    std::this_thread::sleep_for(std::chrono::seconds(10));
    // Or this:
    while (waiting) { }
}
```

Either statement holds up the message loop from inside a callback and prevents message processing: the first sleeps for 10 seconds, and the second is an infinite loop that blocks everything. The guide advises keeping callbacks fast and handing long operations to async code or threads.